For teams that want to learn when Claude Design is the right tool, how to bring their company's design system into it, and how to carry a piece of work from the initial brief through to the exported file, Anthropic has one session covering all three. It features Katie Hill (Product Marketing, Anthropic) and Dan Gearhardt (VP of Transformation, SimpliSafe), and it is offered on demand. The webinar's title is "Getting Started with Claude Design".